**Caching every turn of a threaded conversation**

Suppose each turn should read prior history from the cache and add the newest turn to it. With message threads (a Claude API beta in which the server holds the conversation), repeat one identical caching setting on the create request and on every continue request; the value cannot change mid-thread. The API places it on the final block in `messages` that can be cached. That setting is the top-level `cache_control`. In this Python SDK continue request, `first` is the response to a create request that sent the same value:

```python
second = client.beta.messages.create(
    model="claude-opus-5-6",
    max_tokens=1024,
    cache_control={"type": "ephemeral"},
    messages=[
        {"role": "user", "content": "How long does standard shipping usually take?"}
    ],
    thread={"type": "continue", "previous_message_id": first.id},
    betas=["message-threads-2026-08-12"],
)
```